`DESIGN_NOT_FOUND` signals a wrong design ID, according to the Canva Connect API reference in the canva-creator skill of Anthropic's small-business plugin. A design ID identifies one Canva design and is the value passed as `design_id` when exporting. The remedy that the reference gives Claude is to re-list the designs and confirm the ID. The same reference shows this call for listing designs by name:

```
GET /designs?ownership=any&query={template name}
```